If your company runs several AWS accounts across several regions, only one combination is right for a workspace's encryption key on Claude Platform on AWS. The account is the one hosting your Claude organization, and the region is whichever region the workspace is in. An AWS KMS key created there is the key you later add in the Claude Console and attach to the workspace, which is the setup called customer-managed encryption keys, or CMEK.